**Q: We're moving a JavaScript codebase to TypeScript. I assumed Anthropic's Claude Code Migration Kit was the right tool. Is it?**

Mostly not, according to the kit's own README (GitHub repository anthropics/code-migration-kit-with-claude-code). The Claude Code Migration Kit is a set of prompts, templates and scripts for large-scale language migrations with Claude Code, and its README calls JavaScript→TypeScript the most common migration by volume. It then says that for this move "you mostly don't need any of this." The reason is that TypeScript is a superset of JavaScript, so adoption can be incremental: you convert file by file, and you never have to maintain a parallel codebase in a second language while the work is under way.